**Keeping a key audit from breaking production**

An audit rule that flags every API key lacking an expiry date does not check whether the key is carrying live production traffic. If the script deactivates what it flags, requests made with those keys fail right away. The safeguard for a Claude Console organization is a dry run: print the flagged keys, have someone review them, and only afterward make the Admin API call that deactivates them. In the Anthropic Python SDK (1.1.0 or later, with an admin credential), the call to hold back is `client.beta.organization.api_keys.update(key.id, status="inactive")`.